Pointing Claude Desktop at Microsoft Entra ID for sign-in to an LLM gateway takes two filled fields and two blank ones. Enter `https://login.microsoftonline.com/YOUR_TENANT_ID/v2.0`, using the real tenant ID, as the **Issuer URL**, and the registered Application (client) ID as the **Client ID**. Type nothing in **Redirect port**, and nothing in **Scopes** so that the default applies. A browser sign-in may appear later during **Test connection**. All four fields sit under **Gateway SSO IdP (OIDC)** in **Developer > Configure Third-Party Inference…**.